Halfway through tidying a mobile app's repository, an engineer's Claude agent stops and waits instead of carrying out its next action. He copied the agent definition from a teammate and suspects a hang. The definition, sent to `POST /v1/agents` in Claude Managed Agents (beta `managed-agents-2026-04-01`), contains this toolset:

```json
{
  "type": "agent_toolset_20260401",
  "default_config": { "permission_policy": { "type": "auto" } },
  "configs": [
    { "name": "web_fetch", "enabled": false },
    { "name": "web_search", "enabled": false }
  ]
}
```

The `default_config` line sets the `auto` permission policy on the agent toolset. Under `auto`, a tool call can pause to wait for approval, which fits what he sees. His code has to expect such pauses and answer them with `allow` or `deny`. For runs that nobody is watching, the answer is `deny`.